After a sign-in change, Claude Code lets you pick which sign-in a conversation continues under. Staying on the current one gives that account the conversation's history, files Claude read included. You can stay and work in a copy with **Copy to … and continue**, or stay in the original conversation with **Continue, and don't ask again**, which also skips the dialog for other sessions from the original sign-in. To return to the original sign-in, select **Change login** and use the account and organization listed under **Started as**. These options belong to the "This session belongs to another account" dialog.